Amara, a developer at a travel booking company, has finished reworking the search filters on a feature branch. The tester who will check it asks what the change could have disturbed and which checks to repeat. Amara knows the code, but not the team's library of test cases in Qase.

The Quality Supervisor plugin in the Claude marketplace includes `analyzing-change-impact` for this handoff. According to the listing, it analyzes what a feature branch changes and produces two things: an impact analysis written for QA, and a regression/new checklist. A regression check confirms that something which worked before still works. The result is grounded in the project's existing Qase cases, so it draws on cases the team already has. The listing says to use it when the user asks for an impact analysis, so Amara asks Claude for one on her branch.